After the platform's eligibility mark is removed, a customer's `programs.efs` field (C# and Go: `Programs.Efs`) usually empties within seconds, but on some Claude Platform user profiles it stays set or fills again. One explanation is that the removal left another Enterprise Frontier Safeguards (EFS) approval untouched. In that situation the traffic move, which comes before the mark's removal, is the action that ends EFS through the platform. The surviving approval is the one Anthropic gave to the customer's own application.